# Hooks and the status line as managed settings in Claude Code

An organization that manages Claude Code in the terminal from the Enterprise Admin Console writes JSON on the console's **Claude Code** page. Two keys in that JSON, `hooks` and `statusLine`, run commands on each developer's computer. A hook is a command tied to an event in Claude Code, such as the moment before a tool call, and `statusLine` sets the command behind the status line. Claude Code treats both as managed settings, so it applies them without asking the developer first.

A hook can stop a tool call, and it can also approve one. When the organization's hook answers `allow`, Claude Code goes ahead with the call and doesn't prompt the developer. The exception is a call that matches a deny or ask rule. An approved Bash command runs outside the sandbox by default.

Two of the conditions for delivery are the Claude Code version and the computer's acceptance of the organization's commands.

**Version.** Both keys need Claude Code 2.1.336 or later. An older release ignores them and keeps using the organization's connection, so its user works without the hooks. Setting `requiredMinimumVersion` in the computer's managed settings keeps those releases from starting.

**Acceptance.** A computer applies `hooks` and `statusLine` only when it accepts the organization's commands. A computer that has no managed settings accepts them, with one exception: it doesn't if another organization's commands ran in the developer's user account within the last 30 days.